**Claude Code events without `prompt` or `agent` hook support**

`ConfigChange`, `CwdChanged`, `DirectoryAdded`, `Elicitation`, `ElicitationResult`, `FileChanged`, `InstructionsLoaded`, `Interrupt`, `MessageDisplay`, `Notification`, `PostCompact`, `PostModelSwitch`, `PreCompact`, `PreModelSwitch`, `PreSkillShellCommand`, `SessionEnd`, `StopFailure`, `SubagentStart`, `WorktreeCreate` and `WorktreeRemove` are Claude Code hook events that take `command`, `http` and `mcp_tool` hooks. None of these twenty supports `prompt` hooks, which use an LLM to evaluate an action, or `agent` hooks, which spawn a verifier with tool access.